`deletion_protection`, on the Terraform resource `anthropic_beta_claude_tag_slack_channel`, is read from Terraform state rather than from your configuration. As a result, a single apply can't both turn the protection off and remove the Claude Tag channel. Apply `deletion_protection = false` on its own, and remove the channel in a later apply. The rule concerns the Claude Tag API, a beta for Claude Enterprise organizations only.